Claude Fable 5.2 introduces four changes that can break code written for Claude Fable 5.1. A failed prefix check, which tests whether content before a thinking block changed, returns a 400 error. Most models can't read Claude Fable 5.2's thinking blocks, so switching back to Claude Fable 5.1 drops them with no error. The earlier `computer_20251124` computer use tool returns an error on every platform except Amazon Bedrock. With the beta advisor tool, a Claude Fable 5.2 executor requires Claude Fable 5.2 or Claude Mythos 5.2 as its advisor.